**Pass criteria: a review checklist for the healthcare contracts engine**

A reviewer of changes to the contracts engine in anthropics/healthcare (the MCP server in `servers/documents/`) can ask for the evidence below, all of it defined by the contracts `verify` skill.

**After engine changes: the core tool chain**
- The chain was driven in order: `corpus_prepare` on a temp directory with a .txt file, `write runs/briefs`, `find`, `coverage`.
- `find` with `cites: [{doc_id, lines, has}]` returned one citation per cite with `kind:"exact"`.
- A bogus `has` caused only its own row to be rejected, and the batch survived.

**For the sweep** (`sweep.mjs`, one toolless extraction per document, no agent loop)
- It ran with `--limit 2` against a scratch `CLAUDE_HEALTHCARE_DATA` database.
- A `--groups` run with one two-document family JSON produced `family:<label>` workers in `shard_coverage`.

**For parallelism after a real run**
- Reader agents, used only for the rescue pass and no-CLI surfaces, were launched as parallel Agent calls in a single message (10-wide, `getMaxToolUseConcurrency`).
- Worker time windows overlap and do not chain end-to-start in this query:

```
sql "SELECT worker, min(created_at), max(created_at) FROM findings WHERE run_id='<id>' GROUP BY worker"
```

**For concurrency changes**
- At least 16 servers were raced with `&` under `/bin/bash`. `nice(5)` failures from zsh backgrounding under the CC sandbox are bogus.
- Both a fresh and a warm database were used, with at least 60 trials each.
- Any Desktop-side reproduction evidence came from grepping `LocalMcpServerManager` in `~/Library/Logs/Claude/main.log`.